**Giving Claude extra information after a tool call in Claude Code**

Sometimes a hook knows something that Claude should read together with a tool's result, for example that the file just written is generated by a build step. In Claude Code, a `PostToolUse` hook delivers such text by returning it as a string in `additionalContext`, which is placed in Claude's context alongside the result.

```json
{
  "hookSpecificOutput": {
    "hookEventName": "PostToolUse",
    "additionalContext": "This file is generated by the build step."
  }
}
```